**What a `model` override does not inherit**

A `model` override, set inside `agent_with_overrides` on a Claude Managed Agents session (beta, header `managed-agents-2026-04-01`), takes neither `effort` nor `inference_geo` from the agent. Both are applied when the override includes them. When `effort` is missing, the session runs at that model's default effort level. When `inference_geo` is missing, the agent's pin is cleared for that session. The override below omits both:

```json
"agent": {
  "type": "agent_with_overrides",
  "id": "agent_abc123",
  "model": { "id": "claude-opus-5-6" }
}
```